**Questions and answers: the `cwd` signal and session-start suggestions in Claude Code**

*Can Claude Code recommend a marketplace plugin before the user types anything?*

Yes, through the `cwd` signal. A plugin's entry in `marketplace.json` can include a `relevance` block with signals, which are patterns tested against the session. If a `cwd` signal matches the working directory and the plugin isn't installed, a one-line session-start notification appears before the user sends a first message. No other signal can match that early.

*What does the field look like?*

It is an array of glob patterns that Claude Code matches against the session's working directory:

```json
"relevance": {
  "topic": "Terraform",
  "signals": {
    "cwd": ["infra"]
  }
}
```

A pattern matches the directory itself and everything under it, so `infra`, `infra/` and `infra/**` behave identically.

*How many directories can be listed?*

`cwd` accepts at most 10 patterns, and each pattern may be up to 256 characters long.

*Can users or projects silence the notification?*

They can, in two ways. Setting `spinnerTipsEnabled` to `false` at the user or project level turns it off. Replacing the built-in tips through a `spinnerTipsOverride` with `excludeDefault` does too. Either one also removes the plugin's spinner tip, the message with the `/plugin install` command that appears below the spinner while Claude is responding.

*Does silencing it hide the plugin everywhere?*

No. A matching plugin that isn't installed stays pinned to the top of the `/plugin` Discover tab, because that pin is unaffected by both settings.